**Keeping repository content current in a Claude project**

After a repository goes through major changes, or just before you ask Claude for a fresh analysis, the content in your Claude project (a workspace whose chats share background documents) should be brought up to date. The **Sync now** control, found on the repository in project knowledge, pulls in the newest changes. Doing this periodically, and at those two points in particular, is the best practice that Claude's GitHub integration calls "sync regularly."